`storage_not_ready` can reach a platform's logs just after one of its workspaces gets a bucket, when the platform offers Enterprise Frontier Safeguards (EFS) to its customers on Claude Platform. It arrives as a 503 error on Messages API requests. The response to it has two parts: send the request again in a minute, and verify the setup before the workspace carries any real traffic.